**Q: Okay, I found out how recent each Claude model's training data is, but I want to learn more about the models themselves. Where should I look?**

Go to the Models overview page in the Claude Docs, which has more detailed information about Claude models. A knowledge cutoff tells you one thing about a model: the date up to which its training data runs, after which it may not be aware of events or information. Knowing that Claude Opus 5.6 and Claude Sonnet 5.6 were both trained on data up until October 2026, for example, only shows that they match on that date. For anything more about those two or other Claude models, Models overview is the page to consult.